**How to search maintenance history with the breakdown-diagnosis skill**

This procedure is the one that the breakdown-diagnosis skill in the Claude for Manufacturing plugin sets for Claude when a machine is down. Its target is the close-out note, the free text a technician writes on a work order, which the skill describes as the highest-value input here and the least used anywhere.

1. **Set the scope.** Search the failed asset first, then its siblings of the same model. A machine too new to have records is therefore not a dead end. Give more weight to recent records and to similar symptoms.
2. **Query in code.** Run two filters: one on the asset's ID, and one across every asset of the same model using the symptom's own words.
3. **Keep the results.** Enter the work orders each query returned, by number, in the figures block described in `../../shared/computed-figures.md`. Print any count from the filter, and when reporting an absence, name the filter that came back empty. Statements such as "This asset has eleven prior records" have been wrong when written from memory.
4. **Run the template check before citing any note, every time.** Group all close-out notes by exact text, and for each group count the distinct assets and the distinct makes and models. The grouped result also goes in the figures block. According to the skill, omitting this check is how two runs on identical data end up citing different work orders; with it, "the cited set is a function of the data."
5. **Cite what qualifies.** A note that appears once is that asset's own evidence. The same failure recurring on siblings of the same model is cited as a fleet pattern for that model, with the work orders named. Identical text across different makes is never cited as this machine's evidence.